**Q: Does the Bio-Research plugin's Risk Assessment skill deal only with whether a project will work, leaving impact aside?**

That is its focus, yes. The Risk Assessment and Assumption Analysis skill in Anthropic's Bio-Research plugin describes a two-axis evaluation as the most important concept in choosing a scientific problem. Likelihood of success runs along the X-axis, and impact if successful runs along the Y-axis. Both axes matter to problem choice, but this particular skill concentrates on the X-axis. Its job is to help a scientist move a project rightward, toward a higher likelihood of success, by analyzing the project's risks systematically.